**The `moved` block and sensitive values in the Anthropic Terraform provider**

A `moved` block lets a skill, RBAC group or RBAC group member in the Anthropic Terraform provider go from its beta type to the type without `beta_`, a feature added in 0.4.0. Anthropic's changelog says to apply that move before any other change. Until the move is applied, a plan that changes or destroys the resource shows values that the configuration marks as sensitive. A resource holding such a value plans an update that changes nothing.